**New admin here, with a mix of Macs, Windows PCs and Linux boxes. Do I need a special Anthropic tool to get `managed-mcp.json` onto all of them?**

You don't. Any process that can write to a system path with administrator privileges can deploy `managed-mcp.json`, the file that fixes which MCP (Model Context Protocol) servers Claude Code loads. Across a fleet, the job usually goes to device management tooling:

- **macOS:** Jamf or a configuration profile
- **Windows:** Group Policy or Intune
- **Linux:** your fleet management tool of choice

Those tools are examples, and administrator write access is the actual requirement. Server-managed settings can't do this job, because `managed-mcp.json` is a standalone file that they cannot deliver.